The `workspace:manage_tunnels` scope is what an access token needs in order to manage MCP tunnels on Claude Platform. The token is issued through Workload Identity Federation. Tunnels are created inside a workspace, which is a division of an organization used to separate projects, environments or teams. Their management still follows a different credential path from key-based work, because an API key is not the credential for it. Code that administers tunnels should obtain this access token first.